Deciding which conversations a Claude Code assistant sees is necessary when the assistant is connected to a person's texts through the Messages database itself. Direct reads of `~/Library/Messages/chat.db` are not limited to one chat: a text from any contact, in any conversation on that Mac, reaches the gate that filters incoming messages. The iMessage channel plugin in anthropics/claude-plugins-official works this way, and it relies on access control to choose which conversations pass through to the assistant.